# Code review: a push-to-talk keybinding for Claude Code hold mode

A developer who uses Claude Code voice dictation in hold mode, where recording runs while a key is held, proposed this `~/.claude/keybindings.json` with the note "adds `v` as a second dictation key alongside `Space`":

```json
{
  "bindings": [
    {
      "context": "Chat",
      "bindings": {
        "v": "voice:pushToTalk"
      }
    }
  ]
}
```

**Comment 1: the description is wrong.** `voice:pushToTalk` accepts one key at a time. Binding `v` replaces the default `Space` binding, so there will not be two triggers.

**Comment 2: `v` is a poor key for hold mode.** Hold detection depends on key-repeat, and a bare letter gets typed into the prompt during the warmup. Either stay on `Space` or pick a modifier combination, which starts recording on the first keypress without warmup. Most keys work in tap mode, which has no warmup. `Caps Lock` is not an alternative in either mode, because keys that never reach terminal applications can't be bound, and trying it shows an error.

**Suggested change:**

```json
{
  "bindings": [
    {
      "context": "Chat",
      "bindings": {
        "meta+k": "voice:pushToTalk",
        "space": null
      }
    }
  ]
}
```

The `"space": null` line can stay for readers or be deleted, and behavior is identical either way.

**Comment 3: check the motive.** If the change was made because holding `Space` did nothing, look at the prompt first. Spaces that keep accumulating suggest that dictation is off, which `/voice hold` fixes. One or two spaces followed by nothing mean dictation is on and the hold isn't being detected. Detection needs key-repeat events from the terminal and fails when the operating system has key-repeat disabled. In that case, `/voice tap` avoids the requirement.